**Q: First time writing a host allowlist for an agent's sandbox. How do I judge whether a domain is safe to add?**

Two rules apply to `allowed_hosts` (Java, PHP: `allowedHosts`; C#, Go: `AllowedHosts`), the list of reachable hosts in a `limited` Claude Managed Agents (beta) cloud environment:

- List only hosts that you operate or trust.
- Avoid `*.` wildcards and shared-hosting domains where anyone can publish content.

An exact name such as `help.example.com` for your own help center passes both. The entry `*.example.com` is a wildcard, so spell out the specific hosts instead. The rules are strict because an allowed host accepts uploads from the sandbox, and a prompt injection could use any reachable host to copy files out.